A summary of many tuning rounds contains plenty of small numeric shifts, and emphasizing all of them would bury the real ones. For a Claude-powered app improved with `/claude-api hillclimb`, any delta that stays inside noise is therefore dimmed or left out, and the rest are flagged. The numbers are laid out one round per row, with a single line on the change, train and test scores, and guardrail columns expressed as ratios to baseline. That layout is the per-round table.